Each spring, a vineyard cooperative asks Claude Fable 5.1 to divide shared harvesting equipment among forty growers. The job reasons at great length, and the web request often drops before an answer arrives. A retry loop has not helped.

Thinking lengthens response times on the Claude API, and a request with more than about 32,000 tokens of thinking can hit timeouts and connection limits. Batch processing is the way to run a request of that size, so the allocation job should be submitted as a batch instead of waiting on a live connection. Disabling thinking is not possible here, since Claude Fable 5.1 returns a 400 error for `"disabled"`. Smaller questions from growers can remain ordinary requests, with a lower `output_config.effort` when latency matters, because that scales down the whole response, thinking included.